**Q: I want to hand Claude Opus 5 a huge pile of transcripts and get a long report back. How much fits going in, how much can come out? And does Dreams work with it?**

Input and output have different ceilings. Claude Opus 5 (`claude-opus-5`) shipped on July 24, 2026, with a 1M token context window. That figure is the default and also the maximum, so there is no larger window to request. Output is capped separately at 128k tokens, which is the number that limits the length of your report.

Dreams support came about a week after launch: Claude Opus 5 became a supported model for Dreams on August 1, 2026. Dreams was a research preview at that point.